# Design note: empty and false values in Compliance API activities

We store activities from `GET /v1/compliance/activities` in a reporting table. Several fields are filled only under certain conditions, and a blank cell can mislead. This note sets the display rule for four of them.

**`action` on `mcp_tool_policy_updated`.** This activity logs a permission restriction on an MCP tool being set or cleared. One situation gets the value `"reenabled"`: the change lifted the organization-wide block that a HIPAA configuration places on the server. Every other restriction change leaves the field unset, and the schema also allows `"unspecified"`. Rule: the column is nullable, and a null is displayed as an ordinary restriction change.

**`attestations` on the same activity.** The array holds legal attestations, "safe_for_phi" for instance, that accompanied this particular change. Servers that already carry one are not asked a second time, and a request without any yields an empty array. Rule: the label reads "attestations given with this change", never "attestations held by the server".

**`attested_internal` on `meeting_assistant_started`.** For the Claude Meetings assistant, this boolean shows whether the member's app stated that all people in the meeting belong to the organization. That statement rests on the member's confirmation or on the app's check of the invitation. Two cases are always false: calendar-driven starts, where `start_path` is `scheduled`, and starts the app sent by itself. Rule: false is shown as "not attested", never as "external people present".

**`join_failure_reason` on `meeting_assistant_updated`.** It explains why the assistant did not join, and it has a value only if `action` equals `join_failed`. We accept `assistant_error`, `audio_check_failed`, `not_admitted`, `stopped_before_join`, `verification_challenge`, `wrong_account` and `unspecified`. Rule: the column is hidden for all other actions.